The `/work/stats` and `/work/{work_id}/stop` REST endpoints monitor and control the work queue of a Claude Managed Agents self-hosted environment:

```
GET  /v1/environments/{id}/work/stats
POST /v1/environments/{id}/work/{work_id}/stop
```

The `GET` request reads the queue's statistics, and the `POST` request stops one work item. Each needs `x-api-key` and the `managed-agents-2026-04-01` beta header; the environment key isn't the credential for either. Call them from outside the worker host to keep the organization-scoped API key away from agent tool calls.